**One message or several?**

A developer named Tobias is wiring up a help box on a furniture shop's delivery page. His code already looks up matching articles before it calls Claude. For "When will my sofa arrive?" it finds two, and he is unsure whether each article should travel in its own message ahead of the question.

In the Claude API, an app that searches first puts everything in one user message: the customer's question plus one `search_result` block for each document found. A `search_result` block holds a document's `source`, `title`, `content` and `citations` setting.

So Tobias's single user message contains a block for "Delivery times," a block for "Tracking an order," and the question itself. Both blocks have `"citations": {"enabled": True}` in his Python code, because mixing enabled and non-enabled search results makes the API return an error.